**Async tool calls and risky tools**

An async tool call in the Claude API is a custom tool call that your application first answers with a running result (`"status": "running"`) and completes later. On a model that supports async tools, Claude can call other tools while that call is running. One of them can be a risky tool, such as a deploy or a payment, called before an approval or a check has passed. Enforce any approval or check of that kind in your application's own code.